**Q: I'm about to hook a plant's software up to the Claude for Manufacturing plugin. Is there a cheat sheet of what plants usually run and how hard each system is to reach?**

There is. Claude for Manufacturing, in the anthropics/claude-plugins-official GitHub repository, has a `custom-connector` skill with a reference file called `known-systems.md`. It surveys common ERP, MES, historian/SCADA, quality and PLM systems and assigns many of them a tier on the skill's access ladder, the numbered routes for reaching a system's data. The file is meant to give the engineer a head start. It also says to re-verify at build time, because the landscape moves quickly and "a system that was Tier 3 last quarter may be Tier 1 now."